Keeping cost flat while a catalog grows from 7 tools to 502 is possible when only the tools the agent relies on are loaded at the start. On Anthropic's 20-issue triage job with Claude Sonnet 5 and prompt caching, such runs cost $0.55 to $0.56 at all six sizes tested (7, 17, 52, 102, 252, 502), against $1.02 for a fully loaded 502. The agent never searched for or called a deferred tool in these August 2026 runs. The setup marks the extra definitions `defer_loading` and places them behind tool search.